Wealth.com's estate insights, as the `estate-and-tax-brief` skill in Anthropic's Claude for Financial Advisors plugin describes them, are recorded per document and cover problems that keep a document from doing its job, such as not being executed, being unsigned or missing pages. The skill tells Claude to present these insights as observations to discuss, not as findings or a legal review, and to note that they can change as documents are re-examined.